**Q: Rule says `team-search/*`, token subject is `Team-Search/worker-1`, exchange refused. Why?**

Letter case. The `subject_prefix` matcher in a Workload Identity Federation rule on Claude Platform compares against the JWT's `sub` (subject) claim case-sensitively, so `team-search/` and `Team-Search/` are different strings.

The matcher works in two ways. With a trailing `*`, it is a prefix match: `sub` must begin with the characters that come before the `*`. Without that `*`, the value has to equal `sub` in full. Changing your rule to `Team-Search/*` accepts `Team-Search/worker-1` along with any other subject that starts with `Team-Search/`. If only that one worker should get through, drop the asterisk and write `Team-Search/worker-1`.